`configs` is a list inside the `agent_toolset_20260401` entry of an `anthropic_beta_agent` resource, and it holds settings for individual tools. Each entry in it is keyed by the tool's name. In Anthropic's Terraform provider (beta), this is how a single tool gets switched off while the toolset stays on the agent:

```hcl
tools = [{
  agent_toolset_20260401 = {
    default_config = { permission_policy = { auto = {} } }
    configs = [
      { web_fetch = { enabled = false } },
      { web_search = { enabled = false } },
    ]
  }
}]
```

The example disables `web_fetch` and `web_search`, with one list entry for each.